**Q: My Claude profile is set to private, so my coworkers on our Team plan can't see anything about me there, correct?**

That isn't correct. If you belong to a Team or Enterprise organization on Claude, people in that organization may see your username, your account name, your photo, and the artifacts you've shared there, even while your profile is private. The username is your unique public @name on Claude, and the photo on your profile is also your Claude account photo. Setting the profile to private doesn't guarantee that those details are hidden from members of your organization. Claude profiles and usernames are in beta on Ultra plans.